**My understanding is that NumbersGame MCP is read-only, so Claude can report on QuickBooks Online or Xero but can't change anything. Correct?**

No, NumbersGame MCP also writes back to the ledger. Its Claude marketplace listing says that it creates and updates these records:

- invoices
- bills
- payments
- journal entries
- credit memos
- estimates
- purchase orders
- sales receipts

Both operations apply to that list, so Claude can enter a new invoice or journal entry in the connected books and can also change one that already exists. The listing's headline states the same thing briefly: "Query and update QuickBooks Online and Xero from Claude".